Dr. Okafor leads a materials engineering group at a nonprofit research institute. Her eligibility for the scientists' discount has just been confirmed, yet her lab's existing Claude Team workspace still shows the regular price, and she isn't sure which screen connects the approval to the plan she already pays for.

The place to do it is Settings > Account. There, under Program verifications, a verified user can apply the discounted pricing of the Claude Team plan for scientists to an existing Team plan that they manage. This option depends on having already finished the eligibility application at claude.ai/labs-verification/attestation, which she has done. If her current Team plan is billed annually and she applies the discount partway through the term, she should expect the plan to move to monthly billing at the discounted rate.